`Citations = new CitationsConfigParam { Enabled = true }` is the assignment that switches on citations for a `DocumentBlockParam` in the Claude API C# SDK. Citations link parts of the response text to passages in supplied material. The setting belongs to the individual document block, so it is written on each document that should be cited.

```csharp
new DocumentBlockParam
{
    Source = new PlainTextSource("Orders ship on Mondays and Thursdays."),
    Title = "Shipping Schedule",
    Citations = new CitationsConfigParam { Enabled = true },
},
```